Aisha reviews everything that runs on her machine. She has turned on the experimental Claude Code option that makes Claude script its tool calls, yet the conversation shows her only diffs and commands. She can't find the script that produced them and suspects the option isn't working.

This is how Code Mode normally looks. In Code Mode, Claude writes JavaScript that makes several tool calls in one step, and the conversation displays those tool calls, such as an edit's diff, and not the JavaScript itself. To read the code, Aisha presses `Ctrl+O`, which opens the transcript viewer. Each piece of code is listed there as a collapsed **Code** row, with a hint for how to expand it. She expands the row for the step she cares about and reads the JavaScript behind the edit.